Five platforms carry the app: the web, Windows, MacOS, Android and iOS. A traveler on any of them can use Tineo, the trip-planning service that also offers a plugin for Claude in the Claude marketplace. For further information about the product, its marketplace page sends readers to the address https://tineo.ai.